**Compatibility sheet: Claude Managed Agents session event stream**

The session event stream is the interface through which an application sends events to a Claude Managed Agents session and receives events from it. This sheet collects where the feature runs and which models it accepts.

**Status and platforms.** The feature is in beta, and its beta header is `managed-agents-2026-04-01`. Python code reaches it at `client.beta.sessions.events`. Four platforms offer it, all at beta status: Claude Platform on AWS, Amazon Bedrock, Claude Models on Google Cloud (Anthropic managed), and the Claude API.

**Supported models by family.**

| Family | 5-series model names | 4-series model names |
| --- | --- | --- |
| Opus | claude-opus-5, claude-opus-5-5, claude-opus-5-6 | claude-opus-4-5-20251101, claude-opus-4-6, claude-opus-4-7, claude-opus-4-8 |
| Sonnet | claude-sonnet-5, claude-sonnet-5-5, claude-sonnet-5-6 | claude-sonnet-4-6 |
| Haiku | claude-haiku-5-5 | claude-haiku-4-5-20251001 |
| Fable | claude-fable-5, claude-fable-5-1, claude-fable-5-2 | none listed |
| Mythos | claude-mythos-5, claude-mythos-5-1, claude-mythos-5-2 | none listed |

One more model, claude-mythos-preview, is supported and fits neither column. That makes twenty names: thirteen in the 5 series, six in the 4 series, and the preview model. Two names end in a date, claude-opus-4-5-20251101 and claude-haiku-4-5-20251001, and both belong to the 4 series.

**Data retention.** A session is a stateful resource, and its transcript persists until you delete it. The feature is not eligible for Zero Data Retention (ZDR). The single exception is self-hosted Managed Agents under Legacy ZDR.